**How to review a transcript before publishing it in anthropics/claude-code-playground**

An entry in the GitHub repository anthropics/claude-code-playground can link to the session transcript from its build. The README template asks for that link when the transcript can be shared, and for an explanation when it cannot. If a transcript is published, the pre-flight checklist in `_template/PREFLIGHT.md` requires that it has been read from start to finish and checked against every item listed before that requirement. The steps below apply several of those items.

1. **Read the whole transcript.** The checklist asks for an end-to-end reading.
2. **Look for secrets.** Tokens, API keys, credentials, internal email addresses and any other secret must be absent. CI runs a secret scan on the repository, but contributors are told to check anyway, and transcripts and screenshots are named as part of that check.
3. **Look for internal references.** Remove internal codenames, go-links, internal hostnames, internal URLs, Slack links and links to documents that only employees can open. This rule covers transcripts along with the entry's code, comments, prompts and screenshots.
4. **Look for data that cannot be shared.** Customer data, internal metrics, internal benchmarks and evaluation results are not allowed in an entry, so they cannot appear in its transcript either.
5. **Cover the other earlier items.** The same reading also checks the transcript against the remaining preceding items, including the ban on using or mentioning unreleased models.